# How to render a deck to images with Anthropic's pptx skill

Anthropic's GitHub repository anthropics/skills holds skills for Claude: folders of instructions, scripts and resources that Claude loads for specialized tasks. The pptx skill, defined in `skills/pptx/SKILL.md`, covers creating, editing and reading PowerPoint files. Its required visual check calls for converting the deck to images and inspecting every slide.

## The four commands

Run these in order. The script path is relative to the skill's directory, and `output.pptx` is the deck under review.

```bash
python scripts/office/soffice.py --headless --convert-to pdf output.pptx
rm -f slide-*.jpg
pdftoppm -jpeg -r 150 output.pdf slide
ls -1 "$PWD"/slide-*.jpg
```

The result is one JPEG image per slide.

## Why a deletion sits in the middle

The second line, `rm -f slide-*.jpg`, runs before `pdftoppm` writes anything. Its job is to clear stale images left over from prior runs, so the files listed at the end come from the current render.

## After fixing a slide

The skill expects the first render to show a few real problems, such as overlaps, overflow or misalignment. Once those are corrected, it tells Claude to rerun all four commands, starting again from the `soffice.py` line. Running `pdftoppm` alone is not enough, because `pdftoppm` reads `output.pdf`. Until that PDF has been regenerated from the edited `.pptx`, the images cannot reflect the changes.